YAML frontmatter supplies the discovery information for an Agent Skill, a package of instructions and resources for Claude. Claude loads it at startup and includes it in the system prompt:

```yaml
---
name: pdf-processing
description: Extract text and tables from PDF files, fill forms, merge documents. Use when working with PDF files or when the user mentions PDFs, forms, or document extraction.
---
```

Until the Skill is triggered, these two values are the only parts of it that occupy context, so many Skills can be installed without a context penalty.